A museum educator is preparing an exhibit loop from a video stored in his MegaScenes library. The display in the gallery calls for 2160p, while a colleague making a web version only wants the same clip at double its current size. They wonder whether one tool can handle both requests.

The HD Video Upscaler plugin in the Claude marketplace offers two ways to set the output size. One is a scale factor, 2x or 4x, which enlarges the video relative to its original dimensions. The other is a target resolution: 1080p, 1440p or 2160p. The educator would choose 2160p to match the gallery display, and his colleague would choose 2x. In both cases the plugin works on a video from the MegaScenes library and saves the upscaled result back there.